**Quick one: adding computer use to an app on Claude Opus 4.8. Is there just one supported tool version?**

There are two options. Claude Opus 4.8 supports computer use through either of these:

- the `computer_toolset_20260801` toolset
- the `computer_20251124` tool version

Note the difference in kind: the first identifier names a toolset, and the second names a tool version. A similar-looking identifier, `browser_toolset_20260801`, belongs to the browser use tool, which Claude Opus 4.8 also supports for tasks inside webpages, so take care not to confuse the two toolsets. Computer use on this model works across resolutions up to a maximum of 2576px / 3.75MP, and internal testing shows 1080p images balance performance and cost well.